**Calling Get Spend Limit Increase Request with curl**

Get Spend Limit Increase Request, the Claude API endpoint that returns one spend limit increase request, can be called from a shell with curl. Authentication uses a Bearer token in the `Authorization` header, taken here from the `ANTHROPIC_API_KEY` environment variable. The request's ID comes from `SPEND_LIMIT_INCREASE_REQUEST_ID`, and the optional `anthropic-version` header is set to `2026-10-21`.

```bash
curl https://api.anthropic.com/v1/organizations/spend_limit_increase_requests/$SPEND_LIMIT_INCREASE_REQUEST_ID \
    -H 'anthropic-version: 2026-10-21' \
    -H "Authorization: Bearer $ANTHROPIC_API_KEY"
```